Rahul moved his incident receiver to a new address and registered again with the new URL. Notifications now arrive at both the old and the new endpoint.

In the MCP Events Extension (SEP-3415, 2026-10-05), a webhook subscription is keyed by principal (the authenticated caller), `delivery.url`, `name` and `arguments`. All four are immutable for its lifetime, so an `events/subscribe` call that changes any of them addresses a different subscription. To change where a subscription delivers or what it listens for, Rahul calls `events/unsubscribe` for the old one and `events/subscribe` for a new one. The unsubscribe parameters name the old values:

```jsonc
{
  "name": "incident.created",
  "arguments": { "severity": "P1" },
  "delivery": { "url": "https://proxy.example.com/hooks/client123" }
}
```

Immutability prevents `name` or `arguments` from changing in place while an upstream listener stays bound to the old values.